# Design note: remote and local connectors across the Claude apps

A connector links Claude to an outside app or service so that Claude can find information there and act for you. Connectors come in two kinds.

The majority are **remote**: services that you sign in to. A **local** connector is a desktop extension that runs on your own computer in the Claude desktop app. Its packaging format is the MCP Bundle, abbreviated MCPB.

Each app supports a particular mix:

| App | What it supports |
|---|---|
| claude.ai on the web | Remote connectors, including MCP Apps, which display interactive content in the conversation |
| Claude desktop app | Remote connectors, and local connectors installed as desktop extensions |
| Claude mobile app | Remote connectors |
| Claude Code | The connectors you add in claude.ai, when you sign in with your Claude account |
| Cowork | Connectors and plugins |

A remote connector has wide reach, since the web, desktop, and mobile apps all support that kind. Someone who checks a calendar from both a laptop browser and a phone is served by a remote calendar connector. Someone who wants an MCPB extension running on their computer installs it in the Claude desktop app.

For developers, the Claude Code row covers two environments. A connector added in claude.ai, such as one for an issue tracker, is available both in terminal sessions and in cloud sessions. The condition in either case is that you sign in with your Claude account.